Intent, user utility, competitor evidence and first-party performance are four criteria for deciding which Semrush On Page SEO Checker ideas come first. A Claude marketplace plugin for planning Semrush SEO workflows, Semrush Skills - Automations.app, lists a skill that prioritizes those ideas by these criteria, and its name is `semrush-on-page-opportunities`.